**Q: When MCP says "prompts," who sets them off? Does Claude fire them automatically?**

Users set them off. In the Model Context Protocol (MCP), a prompt is a predefined workflow, and it is the user-controlled primitive of an MCP server. The person using the app decides when a prompt runs by taking a direct action, such as:

- clicking a button
- selecting a menu option
- using a slash command

Claude's own decisions apply to a different primitive, the tool, which is a function that the model chooses to call. Resources, the remaining primitive, are fetched when application code decides. A prompt waits for the user to trigger it.